Two Claude Enterprise organizations that use the Inference hooks file check beta, one with customer-managed keys or zero data retention and one with neither, get a check that works the same way. In both, a covered file attached on claude.ai has its details sent to the AI security server for a verdict. Neither zero data retention nor customer-managed keys alters that process.